**A Skill upload that authenticates with `api-key`**

One version of Claude's Create Skill request drops the `Authorization: Bearer` header and passes the key in a header named `api-key`. Its hostname starts with the resource name in `$ANTHROPIC_FOUNDRY_RESOURCE`, and its path is `/anthropic/v1/skills`. Files still travel as multipart form-data in `files[]`. This variant is the one for Microsoft Foundry:

```bash
curl https://$ANTHROPIC_FOUNDRY_RESOURCE.services.ai.azure.com/anthropic/v1/skills \
    -H 'Content-Type: multipart/form-data' \
    -H 'anthropic-version: 2026-10-21' \
    -H "api-key: $ANTHROPIC_FOUNDRY_API_KEY" \
    -F 'files[]=@/path/to/file'
```